A language school runs everything from three-person conversation groups to large lectures on the same web page. Its product manager asks how sharp each tile should be as rooms grow, and whether the person speaking deserves special treatment.

The Zoom plugin's rendering guide for the Zoom Video SDK for Web, in Anthropic's `knowledge-work-plugins` repository, includes an example strategy based on layout:

```javascript
function getQualityForLayout(totalParticipants, isSpotlight = false) {
  if (isSpotlight) {
    return VideoQuality.Video_720P;
  }
  if (totalParticipants <= 4) {
    return VideoQuality.Video_360P;
  }
  if (totalParticipants <= 9) {
    return VideoQuality.Video_180P;
  }
  return VideoQuality.Video_90P;
}
```

A spotlighted or active speaker gets `Video_720P` whatever the room size. Small meetings of up to 4 participants get `Video_360P`, which the guide calls good quality for all. Medium meetings of up to 9 get the balanced `Video_180P`, and anything larger gets `Video_90P` thumbnails. The guide also states that 720P counts as HD and requires WebRTC mode at initialization.